**"A required sandbox isn't available" in a Claude Desktop SSH remote session**

"A required sandbox isn't available" means that Claude Code exited as it started on the SSH host, because it requires a sandbox that isn't available there. The card's details in Claude Desktop give the reason. If they say `dependencies are missing` on a Linux host, check the host first, install the sandbox dependencies, and have the user send a message in the session. If the host runs Windows, use a macOS or Linux host instead, because Claude Code reports no sandbox on Windows.